**Why did Claude Code's cost metric jump after an upgrade?**

*We rolled out a newer Claude Code build and `claude_code.cost.usage` stepped up overnight, though nobody's working differently. We authenticate with API keys.*

One possible cause is a change in what gets counted. The OpenTelemetry cost counter is incremented after API requests. On v2.1.326 and later, it also includes the requests Claude Code itself makes to its auto mode classifier, provided you use credentials such as an API key, a cloud account, or an Enterprise `/login` sign-in. Your API-key setup meets that condition, so totals can rise when you move from an earlier version to v2.1.326 or beyond. Check which versions you upgraded from and to before comparing dollar figures across the rollout date.